# Releasing a Windows App Built on the Zoom Meeting SDK

The Zoom plugin is a Claude plugin for planning, building and debugging Zoom integrations. It sits in the `partner-built` directory of Anthropic's `knowledge-work-plugins` repository on GitHub, and its reference files include a deployment guide for Windows apps built on the Zoom Meeting SDK. That guide names four things a developer must do when releasing or publishing such an app:

1. Include the SDK files from `\bin`.
2. Include the required Microsoft VC++ runtime libraries.
3. Not re-sign the protected SDK files.
4. Run the cleanup command for upgrades.

## Building needs more than shipping

Development draws on three SDK folders. `\lib` holds the link libraries, `\h` holds the header files, and `\bin` holds the runtime DLLs. A deployment or release needs only the last of these: the runtime DLLs from `\bin` are copied into the app's directory, and the link libraries and headers are not required there.

## Microsoft's runtime travels with the app

Zoom's DLLs are not the whole package. The guide says that the appropriate Microsoft Visual C++ (VC++) runtime libraries must be distributed with the app. No single list covers every build, because both the DLL set and its destination depend on whether the target architecture is x64, x86 or ARM64.

## Some files must keep their signatures

Certain SDK files, `CptHost.exe` and `CptShare.dll` among them, are protected, meaning that they cannot be re-signed or given a new digital signature. Doing either causes Error 105035 and fatal errors. The stated solution is to skip the protected files in the code signing process during build and deployment.